**Giving webhook-started sessions a Sentry credential**

When a Sentry webhook starts a Claude Managed Agents session, that session needs a Sentry credential of its own. The sentry-autofix quickstart keeps it in an Anthropic vault, so neither the access token nor the refresh token appears in the agent prompt, on a command line, or in `.env`. The tokens come from an OAuth grant obtained with PKCE after a URL is printed for you. The command doing this is `npm run sentry-login`, which the setup script invokes:

```bash
./agents/setup.sh
```